Every Monday, Jonas runs a Claude Code skill that searches his game studio's localization files for untranslated strings. He wants it to read and search through the whole set without stopping to ask his approval along the way.

The `allowed-tools` field in the skill's `SKILL.md` frontmatter pre-approves tools for that job. It lists tools that Claude can use without asking permission once the skill is invoked. The approval is temporary and tied to invoking this skill. Jonas can write the value as a space-separated string, a comma-separated string, or a YAML list.

```yaml
---
name: find-untranslated
description: Find strings that have no translation yet
allowed-tools: Read Grep
---
```

The field name must match exactly, hyphen included, because Claude Code ignores a field it doesn't recognize without reporting an error.